An indie film company has let its agent fan work out across many background helpers, and now the developer is staring at a blank instructions field. Some days bring one location agreement; the week before a shoot brings ninety crew contracts.

With dynamic workflows enabled in Claude Managed Agents (beta), the agent decides from its `system` prompt whether to start a workflow run, a background job in which many agents work in phases. A good prompt covers both sides of that decision, as this one for a `claude-opus-5-6` contract-review agent does:

```text
You review contracts. When you're asked to review more than a few contracts, start a workflow run that reads them in parallel and combines the findings. Review one or two contracts yourself, without a run.
```

The second sentence sends the ninety contracts to a run, and the third keeps the lone agreement with the agent. Avoid "always use a workflow run", since every agent in a run uses tokens.